Sam often splits his screen, so his terminal changes size through the day. The script behind his Claude Code bottom bar called `stty size` to learn the width, and the call kept failing even though it works fine at his normal shell prompt.

The script for the Claude Code status line, the customizable bar at the bottom of the interface, isn't connected to the terminal, so calls that ask the terminal directly, `stty size` included, can fail. Claude Code passes the size in environment variables instead: `COLUMNS` holds the width and `LINES` holds the height. Both are updated every time Claude Code runs the script, so a resized window is picked up on the next run.

```bash
width=$COLUMNS
height=$LINES
```

Sam replaces the `stty size` call with these reads and sizes his output from them.